Comparing averages over many prompts is the recommended way to judge Claude API effort levels, the settings for token spending on a response. A single run can mislead. When Anthropic ran the same prompt three times on Claude Opus 5.5, thinking dropped to 19 tokens in one `high` run, while no `medium` run went below 77. Run-to-run variation put the higher effort level beneath the lower one in that case.